**We've had an advisor tool setup running for a while and plan to upgrade only the executor to Claude Fable 5.2, keeping our older advisor model. Any catch?**

Yes, that pairing will be rejected. An advisor tool setup involves two model roles, the executor and the advisor. When the executor is Claude Fable 5.2 (`claude-fable-5-2`) or Claude Mythos 5.2 (`claude-mythos-5-2`), the advisor must also be one of those two models. Naming any other advisor, Claude Fable 5.1 included, produces a 400 error.

Upgrade the advisor in the same change as the executor. Since Claude Mythos 5.2 is open only to organizations verified through Anthropic's verification programs, an unverified organization pairs a Claude Fable 5.2 executor with a Claude Fable 5.2 advisor.